To run pyvar's operational-risk functions from Claude, there is a skill that executes them on the live pyvar.com API. All 44 of those functions, among them Basel SMA capital and scenario analysis, are handled by that one skill, according to its Claude marketplace listing. The skill is called `pyvar-operational-risk`, and it comes as the one item included in the marketplace plugin Pyvar Operational Risk.